"Retired" in Anthropic's price tables does not always mean unavailable everywhere, as a retired Claude model may remain on other cloud platforms. Claude Opus 4.1 is retired except on Claude Models on Google Cloud (Google managed) and Bedrock. Claude Opus 4 and Claude Sonnet 4 are retired except on Claude Models on Google Cloud (Google managed). Claude Sonnet 4.5 is retired except on Amazon Bedrock (`bedrock-runtime`). Listed Batch API rates per million tokens are $7.50 input / $37.50 output for both Opus models and $1.50 / $7.50 for both Sonnet models.